**Connecting VS Code sessions to Remote Control automatically**

To have Claude Code sessions connect to Remote Control automatically, type `/` in the VS Code extension's prompt box and select **Enable Remote Control for all sessions**. Sessions that you already have open in VS Code are affected too, and they get disconnected if you switch the option off. The minimum extension version is v2.1.203, while reaching sessions in your other VS Code windows takes v2.1.261.